**Q: I'm pulling a Managed Agents session's history with List Events. How do I see what a single model call used in tokens, and whether it failed?**

Look for `span.model_request_end` events in the results of the beta List Events endpoint, `GET /v1/sessions/{session_id}/events`. One is emitted each time a model request completes. Its `model_usage` field holds that request's token usage, and `is_error` (a boolean or null) says whether the request resulted in an error. The `processed_at` timestamp marks when the request completed. To pair the event with its beginning, match `model_request_start_id` against the `id` of a `span.model_request_start` event, whose own `processed_at` records when the request started. You can fetch only these two event types by passing them in the `types[]` query parameter.